Livestorm's Claude marketplace listing shows sample prompts for the plugin. One is "Create a product demo event for next Wednesday with a morning and afternoon session". Another is "Show me which registrants attended more than 30 minutes of yesterday's webinar and rank them by engagement". The listing also includes registering 50 signups for Thursday's product webinar, pulling last month's attendance and registration numbers to calculate the show-up rate, and listing all team members with the admin role across the Livestorm organization.